**The `event_deltas[]` query parameter**

`event_deltas[]` is the optional query parameter on the Claude API's Managed Agents (beta) stream endpoint that opts a connection in to preview events. Only connections that set it receive `event_start` and `event_delta`. It accepts `agent.message` and `agent.thinking` and may be repeated. Neither preview event ever appears in the session's event history.

```bash
curl -G https://api.anthropic.com/v1/sessions/$SESSION_ID/events/stream \
    -d 'event_deltas[]=agent.message' \
    -H 'anthropic-version: 2026-10-21' \
    -H 'anthropic-beta: managed-agents-2026-04-01' \
    -H "Authorization: Bearer $ANTHROPIC_API_KEY"
```